A university IT developer starts the containers that link the course-catalog and library MCP servers to Claude, immediately searches the log, and sees nothing. A minute later a line appears, but it mentions only the catalog.

Both symptoms have defined meanings for an MCP tunnel in Claude Enterprise. The search is for `relay authenticated` in the tunnel client's log, the line showing that Anthropic accepted the connect token. Empty output in the first seconds just calls for running the search again. If the line still doesn't appear, follow the troubleshooting case "The tunnel client never connects."

Once the lines exist, they should list your route names. A missing name, like the library's here, means you add the route. For a research preview tunnel in claude.ai, this applies only on release 3.0.0 or later.